A human resources director is drafting a case for spending more on staff skills as her firm takes on AI work, and she wants the argument in a named executive's words. Anthropic's July 23, 2026 announcement expanding the Claude Certification Program quotes Steve Corfield, head of global business development and partnerships: "The companies that pull ahead over the next twelve months will be the ones with enough skilled people to put Claude to work on their hardest problems." His reasoning was historical: "Every major technology shift has been carried by a trained, trusted workforce, and AI is no different." Corfield added that this was why the world's largest firms were certifying their people by the tens of thousands. The statement is his prediction, made in July 2026.